Priya runs IT for a company of sixty engineers who use Claude Code. She has been asking each of them in chat to restrict what Claude's shell commands can touch, and half of them never got around to it.

She can require Bash sandboxing centrally instead. Bash sandboxing is the Claude Code feature in which the operating system limits where Claude's shell commands can write and which websites and servers they can reach. An administrator requires it on the organization's computers by delivering a policy as managed settings, so it no longer depends on each engineer setting it up.

Priya should begin with one test computer per platform, such as one Mac and one Linux machine, before the wider rollout. Bash sandboxing isn't a security boundary, and some tools and commands still run unsandboxed under the policy.